Before a law school clinic's case summary can be drafted, Claude needs the clinic's supervision style, its plain-language standards and its jurisdiction. Those settings come from `~/.claude/plugins/config/claude-for-legal/legal-clinic/CLAUDE.md`, while the facts come from the case notes. With both in hand, Claude is to write for the requested audience and then route the draft for supervision, where drafts meant for clients or courts usually raise a flag. This sequence is laid out in the `status` skill of the legal-clinic plugin in Anthropic's anthropics/claude-for-legal repository.